`risk detection email` and `refused some addresses` are the strings to search for in the server log when a self-hosted Claude Managed Agents server should have sent a risk detection email and none arrived. Send a test email as part of the same investigation. For a different problem, emails that arrive with no link to the console, set `console.url` and apply the change.